A user can confirm a sensitive action by passing an additional identity check, and the Claude Compliance API logs that completed check in the feed at `GET /v1/compliance/activities`. The verification that was completed is shown as `"webauthn"`, `"device_key"` or `"unspecified"` in the entry's `method` field. An administrator searching for these passed checks looks for the activity type `step_up_authentication_succeeded`.